**How to Set Up a Governed Agent in Runlayer**

Runlayer, a Claude-powered platform for managing enterprise AI clients, includes a feature called Runlayer Agents. The steps below follow the capabilities that Runlayer describes for it and for two related features.

1. **Describe the agent.** Agents are built from natural language prompts, so the starting point is a plain description of the job. The result is a governed agent, and Runlayer suggests the best model and harness to use for it.

2. **Equip it.** Each agent can be given connectors, skills and subagents. The Skills and Connectors feature provides approved access to a catalog of skills and 200+ MCPs (Model Context Protocol connections). That access is available to employees as well as agents, and its purpose is to let both take on real work in the business systems they already use.

3. **Choose when it runs.** An agent can run on a schedule, or it can run on an event trigger.

4. **Turn it on in Slack.** Runlayer lets you do this with one click.

5. **Account for the gateway.** Runlayer's MCP & LLM gateway routes all MCP traffic and all large language model (LLM) traffic through a single gateway. It offers per-connector permissions, meaning that permissions apply at the level of the individual connector. It also offers human approval for potentially destructive tool calls, which puts a person's decision in front of those actions.

The first four steps define what the agent is, what it can reach and when it works. The fifth concerns the controls that apply to its traffic.